When Claude Code stopped with an error during a busy afternoon, Henrik, who leads a small games studio, had one question: had he used up his own allowance, or was the trouble on the server side?

Claude Code 2.1.108 (April 14, 2026) improved its error messages in three ways. First, server rate limits were distinguished from plan usage limits, so the message told Henrik which of the two he had met. Second, 5xx/529 errors, the HTTP status codes in the server error range, showed a link to status.claude.com, where he could look next. Third, unknown slash commands suggested the closest match, so a mistyped command led him to the one he probably meant.

All three required version 2.1.108 or later, which Henrik could check by running `claude --version`.